**When the recipient can't be confirmed**

Research on a cease-and-desist recipient sometimes comes up empty on a critical point: the legal entity may be unconfirmable, or its size unknown with no listing on any public register. The instruction for that situation is to state the gap openly and give the user a choice between supplying the information and pausing until a paralegal or outside counsel runs the confirmation. This fallback closes Step 5.5, counterparty diligence, of Anthropic's `/ip-legal:cease-desist` skill.